# When Get Project Tag Key returns 404

Get Project Tag Key, the Claude API call `GET /v1/organizations/apps/project_tag_keys/{project_tag_key_id}`, answers with `404` in two situations tied to its beta status. The first is a request that is missing the `anthropic-beta: ce-project-tags-2026-10-09` header. The second is a request from an organization that doesn't have access to project tags. The Admin API for project tags is in beta for eligible Claude Enterprise organizations, and the SDKs and the `ant` CLI supply the beta header automatically.